`claude-opus-4-5`, the default deployment name of the deprecated Claude Opus 4.5, comes with a 200k-token context window on Microsoft Foundry. Just one other Foundry model has that size: Claude Haiku 4.5 (`claude-haiku-4-5`). All remaining available models, such as Claude Opus 4.6, Claude Sonnet 5 and Claude Haiku 5.5, have a 1M-token context window on Foundry.